A rollout script crashed halfway through a list of groups, and Daniel, the on-call engineer at a Claude Enterprise retailer, cannot tell which groups were finished. He is thinking about keeping a hand-written log so that he never writes the same setting twice.

The log is unnecessary. With the Set Plugin Installation Setting endpoint of the Claude Plugins API (`POST /v1/organizations/plugins/{plugin_id}/installation_settings/{target}`), writing the value that a target already holds of its own changes nothing. If an RBAC Group already holds `auto_install` for the Plugin, sending `auto_install` again leaves things as they are, so Daniel can rerun the script from the top.

An inherited value is a different case. Writing the `organization` target stops the Plugin from inheriting its marketplace's default, even when the two values match. The Plugins API covers Claude Enterprise organizations without HIPAA readiness enabled.